An `inference_geo` pin is edited through the `model` object of an agent update in Claude Managed Agents (beta). Send `model` with a different geo to change the pin, or leave the key out to remove it. Removal works because a supplied `model` replaces the stored object as a whole, so an omitted `inference_geo` isn't kept. That also happens when the update was meant to change something else in `model`. This Python call clears the pin:

```python
updated_agent = client.beta.agents.update(
    agent.id,
    version=agent.version,
    model={"id": "claude-opus-5-6"},
)
```